`/trace` is a slash command in Living World Kit Lite for RPG Maker, a Claude plugin from oasis-b. It follows one element, which can be a switch, a variable, an item or a quest, through the whole RPG Maker game. Its stated aim is to "find why something does not happen."